Adding instructions does not always improve an agent. A new Skill might activate at the wrong moment, collide with Skills already in place, or give Claude poor directions. To catch this before production, an organization runs the Skill by itself and again next to its existing Skills, confirming accurate triggering, good output, and no regressions in the active set. This required evaluation of Agent Skills happens in the test step of the enterprise lifecycle.